**Why a laptop off the VPN can't open the company organization**

Leaving the VPN can cut a laptop off from a Claude Enterprise organization while a personal account and other organizations stay usable after sign-in. Home Wi-Fi and a phone's mobile data produce the same outcome. Connecting through a listed network is what ends the block. The restriction comes from that organization's IP allowlist, a beta feature that allows its covered apps only from specific IP ranges.